**Q: Our MCP SEP just got accepted, so it's effectively Final now, right? We were going to write the implementation later.**

`Accepted` and `Final` are separate statuses, and the implementation stands between them. SEP-1850, accepted on 2025-11-28, required that reference implementations for a Model Context Protocol (MCP) proposal, or SEP, be complete before the SEP is marked `Final`. The progression runs `Draft → In-Review → Accepted → Final`.

The work must also be traceable: reference implementations have to be tracked through linked pull requests or issues. Your sponsor, the Core Maintainer or Maintainer championing the SEP, follows implementation progress and ensures the reference implementations are finished before the status becomes `Final`.